**What did Claude send to Wolfram Alpha in the cookbook's sample run?**

*Out of curiosity, in the Claude Cookbook demo, was the user's question shortened into keywords before it went to Wolfram Alpha?*

Not in the first example. The Python recipe (April 3, 2024) shows a recorded run for "What are the 5 largest countries in the world by population?". The initial response stopped with reason `tool_use`, the value the code checks to detect a tool request. It held two content blocks: a text block first, then a `tool_use` block naming `wolfram_alpha`. The tool input was:

```json
{
  "search_query": "What are the 5 largest countries in the world by population?"
}
```

The question went through word for word as `search_query`. That describes one recorded run, not a rule about how every query gets phrased.